A dataset of examples stored in a vector database gives a Claude ticket classifier more coverage than one fixed prompt can hold. For each incoming query, a similarity search runs against the dataset and retrieves the most relevant examples. The technique suits cases in which support requests are highly variable and including enough examples in a single prompt is hard. It is worth considering because examples are the most effective way to improve performance.